A backend engineer at a logistics company has a growing `switch` statement that runs each one-click email task differently. Some branches write a log and others forget, so she cannot always tell what ran.

The email-agent demo in Anthropic's claude-agent-sdk-demos repository routes every execution through one component, the `ActionsManager`. Its Actions Specification (v2), in TypeScript, lists the workflow in order. The manager looks up the action instance, the prepared operation that the user clicked, and loads its template by `templateId`. It creates an `ActionContext`, the object that gives handlers full capabilities such as email operations, AI calls and external API access. It calls the template's `handler(params, context)`. After that it logs the execution to `.logs/actions/`, returns the result to the client and injects a result message into the chat session.